A marketing ops lead with messy notes and a half-defined scope after a website-redesign kickoff needs a plan by the next morning. In this scenario from Anthropic's product guide, she has Claude Cowork read `~/Projects/website-redesign/kickoff-notes.md` and produce milestones, tasks, owners, risks and a rough timeline assuming six-week delivery. She receives a markdown document to read and a structured CSV for her tracker. Where the notes were unclear, Anthropic says, Claude Cowork marks the ambiguity instead of making up details.